A newly appointed tenant administrator, Devon, heard from a counterpart at another agency that Claude for Government has a place for checking credit balances and limiting what each organization spends. He scans the navigation in his own tenant admin area twice and finds nothing of the kind. He begins to suspect a browser problem.

What he is looking for is the **Billing** tab, and it is not always present. In Claude for Government, the Billing tab appears in the tenant admin navigation only when credits apply to the tenant. If no credits apply to Devon's tenant, the missing tab is expected behavior. Where credits do apply, the tab opens the Billing page, which lists each billing account's available balance and lets tenant administrators set spend caps for individual organizations.